**Preserving RSIDs when redlining with the docx skill**

The RSID of an original run, shown as the `w:rsidR` attribute on a `<w:r>` element, should survive on unchanged text, says the docx skill in Anthropic's claude-agent-sdk-demos repository. Claude does this by extracting the original `<w:r>` element and reusing it. In the skill's good version of changing "30 days" to "60 days", only "30" is deleted and "60" inserted:

```python
'<w:r w:rsidR="00AB12CD"><w:t>The term is </w:t></w:r><w:del><w:r><w:delText>30</w:delText></w:r></w:del><w:ins><w:r><w:t>60</w:t></w:r></w:ins><w:r w:rsidR="00AB12CD"><w:t> days.</w:t></w:r>'
```

The bad version deletes the whole sentence and inserts it again.